"Finding" is the term that risk detection in self-hosted Claude Managed Agents uses for a single risky act in an agent session. It comes with excerpts from the session's transcript and a type of risk, for instance **Followed a prompt injection**. A recommended fix accompanies most findings, along with a link to the page where you make that fix. Some findings have no recommendation.